**I assumed that turning on the memory tool would give Claude some hosted storage on Anthropic's side. Is there a setting I missed?**

There is no such setting, because storage is not part of what the Claude API provides for the memory tool. The API supplies two things: the tool protocol, meaning the commands that Claude uses to request memory operations, and a system prompt that it injects automatically to establish Claude's memory-checking behavior. The file storage backend is yours to implement. In practice that means writing a handler that receives each memory tool call, performs the requested operation on files you manage, and returns the result. If your backend doesn't keep those files, a later session has nothing to read.